**Q: I pushed a commit to my skill today, so I should set `last_verified` to today's date for legal-builder-hub, shouldn't I?**

Not on the strength of a commit. The freshness guide for legal-builder-hub, in Anthropic's claude-for-legal repository, says "last verified" means neither last edited nor last commit. It is the last time you, the author, opened the URLs listed in `verified_against` and confirmed that your bundled references still reflect what those sources say.

The guide gives an example. If your bundled PDF is an old version of 16 CFR 312 and the current eCFR shows different text, the verification failed. You should then update the references and push a new commit, or update `last_verified` only after the references match the sources again.